A language-flashcard generator needs to pass one plain sentence to its agent, but assigning a Go string to the message body fails to compile.

For a Claude Managed Agents user message, the Anthropic Go SDK (under `client.Beta`) expects `Content` to be a slice of `BetaManagedAgentsUserMessageEventParamsContentUnion`. The sentence goes in the `Text` field of a `BetaManagedAgentsTextBlockParam`, and the union's `OfText` field takes a pointer to that block.

```go
msg := anthropic.BetaManagedAgentsEventParamsUnion{
    OfUserMessage: &anthropic.BetaManagedAgentsUserMessageEventParams{
        Content: []anthropic.BetaManagedAgentsUserMessageEventParamsContentUnion{{
            OfText: &anthropic.BetaManagedAgentsTextBlockParam{
                Text: "Make ten Spanish flashcards about cooking",
            },
        }},
    },
}
```

That value becomes an element of the `Events` slice in `anthropic.BetaSessionEventSendParams`, which is passed to `client.Beta.Sessions.Events.Send` along with the context and session ID. To see the whole reply live, the generator opens the event stream first and sends afterwards.